An approved end customer, one of a platform's customers whom Anthropic has accepted for zero data retention (ZDR), can be recognized by this content in the Claude API user profile retrieved by ID:

```json
{"programs": {"efs": {"features": {"data_retention_exemption": {"status": "active"}}}}}
```

Code that reads the approval descends through four keys before it reaches `status`: `programs`, `efs`, `features` and `data_retention_exemption`. The exemption is therefore neither a top-level field nor a program of its own. It is a feature nested under the `efs` program.